**Q: We just bought a pricey piece of equipment. Will ap-processor book it as an ordinary expense or as something else?**

That depends on your capitalization threshold, the amount above which you treat a purchase as an asset. The coding rules of the ap-processor skill, in Anthropic's small-business plugin, say equipment over the owner's capitalization threshold is coded as a fixed asset, not an expense. The reason given is that the choice changes the P&L (profit and loss statement) and the tax return. The rules set no figure of their own: Claude is told to ask you for the threshold once and remember it. The plugin does not provide tax advice, so review the result, with a qualified professional where appropriate.